**Payment limits compared: Acme Insurance manual, steps 9.4 and 9.5**

The fictional Acme Insurance manual in the desk_agent eval (Anthropic's claude-cookbooks repository) limits repair payments in two ways. Some items are paid at the lower of a billed figure and a reference figure, and others face a fixed dollar ceiling that may be lifted by something in the claim file.

| Item | Payable amount | Exception or condition |
|---|---|---|
| Part | Lower of billed price and list price in Appendix A, the parts catalogue | Still paid when its labor is included in another line |
| Labor | Lower of billed and book hours, times lower of shop rate and the cap for the shop's state and labor type | None on numbers whose labor a surviving line's book hours include |
| Refinish hours | Lower of billed hours and 1.5 per surviving refinish panel plus 1.0 for blending | Blending allowed even with no surviving panel; no depreciation |
| Paint and materials | Lower of billed amount and $40 times payable refinish hours, at most $450 | An itemized invoice on file lifts the $450 limit; no depreciation |
| Aftermarket lines (EXCL-10) | Up to $1,000 in total | Paid in full if a custom equipment schedule is in effect |
| Supplements sent after finished work without supervisor approval | Re-priced, then up to $500 in total | Those requested before the work and approved are ordinary lines |
| Sublet | As billed | Requires an invoice on file |

A second $1,000 limit appears in step 9.5, inside ACV, the vehicle value used in the total loss test. ACV equals the market valuation, plus unscheduled aftermarket equipment with receipts (at most $1,000), minus 50% of the estimated cost of prior unrepaired damage. Because that damage is already inside ACV, the manual warns against subtracting it again.